**I added relevance entries to our marketplace, so why does nobody see suggestions?**

I maintain our Claude Code plugin marketplace and wrote `relevance` blocks in `marketplace.json`. I assumed that was the whole setup, but teammates get nothing in the terminal.

Writing the entries is only half of it. Plugin suggestions in Claude Code involve two roles. The marketplace operator, which is you, writes the `relevance` entries that describe when each plugin fits a session. An administrator then allowlists the marketplace in managed settings. In the terminal, a marketplace that hasn't been allowlisted produces no suggestions for users, so ask your administrator whether that step has been done.